**Sign in with Google Drive**, **Sign in with Google Calendar**, and **Sign in with Gmail** are the buttons that add a Google connector to Claude Tag through Google sign-in. An admin opens **Organization settings > Claude Tag > Claude's connectors**, clicks **Add**, and selects **Google Drive**, **Google Calendar**, or **Gmail**. The connect form lists the Google hosts the connector can reach and offers no scopes to choose. After the admin clicks the matching button and approves the Google consent screen with a dedicated Google account, the credential is saved.